**Briefing: the AMD Skills plugin in the Claude marketplace**

AMD Skills is a plugin in the Claude marketplace, found at claude.com/marketplace/plugins/amd-skills. Its description opens with the words "AMD's verified Agent Skills in one plugin", which state what the package is: a bundle that gathers AMD's verified skills into a single plugin.

According to that description, the plugin handles four kinds of task.

1. **Local AI routing.** It routes image and audio through local AI on Ryzen AI.
2. **Model serving.** It serves large language models (LLMs) on AMD Instinct GPUs, or graphics processing units, and the tool named for this job is vLLM.
3. **Throughput optimization.** It optimizes inference throughput, meaning how much work a running model gets through in a given time, and the tool named for this job is Hyperloom.
4. **Performance analysis.** It analyzes GPU kernel performance and PyTorch trace performance.

Two of these tasks are tied to named hardware. Ryzen AI appears with image and audio routing, and AMD Instinct GPUs appear with LLM serving. Two tasks are also tied to a named tool, and the tools have separate roles: vLLM does the serving, while Hyperloom is for optimizing throughput. LLM serving is the one task of the four for which the AMD Skills description gives both a hardware name and the tool that carries out the work.